**`projects.tags.retrieve` in the Python SDK**

`client.beta.organization.apps.projects.tags.retrieve` reads the project tags, labels such as `cost_code`, on one claude.ai project. It belongs to the beta Admin API for eligible Claude Enterprise organizations and is useful for checking a change or seeing a project's tags before editing them.

```python
client = anthropic.Anthropic()

project_tags = client.beta.organization.apps.projects.tags.retrieve(
    "claude_proj_01KGp4eZNug9ri4kE35RSppq"
)

for key, value in project_tags.tags.items():
    print(f"{key}: {value}")
```

Its response has the same form as an update response. An untagged project returns `tags` as `{}`.